`inference.attribution` and `CMA_INFERENCE__ATTRIBUTION` must be deleted when you upgrade self-hosted Claude Managed Agents from release 0.15.0 or earlier. If either one is still set, the server in a later release doesn't start. In those later releases, every model call to the Claude API includes the session ID, the agent ID, and the environment ID.